# Worked example: watching a long script appear as Claude writes it

A developer tool asks Claude Opus 5.6 (`claude-opus-5-6`) to save a long shell script through a `save_script` tool, and the interface should show the script while it is being written. Fine-grained tool streaming, a stable Claude API feature for latency-sensitive applications, fits this job: it hands over a tool's input as Claude generates it, with no server-side buffering and no JSON validation, so the first fragment of a big parameter such as code or a document arrives sooner.

In the Python SDK, the switch sits beside `name`, `description` and `input_schema`:

```python
client = anthropic.Anthropic()

with client.messages.stream(
    max_tokens=65536,
    model="claude-opus-5-6",
    tools=[
        {
            "name": "save_script",
            "description": "Save a shell script",
            "eager_input_streaming": True,
            "input_schema": {
                "type": "object",
                "properties": {"source": {"type": "string"}},
                "required": ["source"],
            },
        }
    ],
    messages=[{"role": "user", "content": "Write and save a long backup script."}],
) as stream:
    for event in stream:
        if event.type == "input_json":
            print(event.partial_json, end="", flush=True)
    final_message = stream.get_final_message()

for block in final_message.content:
    if block.type == "tool_use":
        print(block.input)
```

The loop prints each `event.partial_json` as it comes in. These pieces travel in the same streaming messages events as standard tool use, and joined together they form the whole tool input. After the loop, `stream.get_final_message()` supplies the message whose `tool_use` blocks carry the complete input in `block.input`.

Deleting the `eager_input_streaming` line changes the timing: nothing prints for `source` until Claude has finished generating that value. With the line in place, output begins when Claude starts the parameter, typically in longer pieces with fewer mid-word breaks. The price is that the streamed JSON may be partial or invalid, so any parse of it needs a guard.